SEP-2260, a Final Model Context Protocol (MCP) proposal created 2026-02-16, explicitly prohibited standalone server push, meaning a server-to-client request such as sampling that is sent with no client request behind it. The pattern had never been explicitly documented or recommended. This Python background task shows the prohibited form: it wakes every 60 seconds and tries to start sampling with no client request context.

```python
# PROHIBITED: Standalone server push
async def background_task():
    while True:
        await asyncio.sleep(60)
        # Try to initiate sampling without any client request context
        await session.create_message(...)  # NOT ALLOWED
```